When a Claude API message thread stops at its token trigger and the automatic summary is missing, the conversation can still go on. You can retry the identical request, reusing its `previous_message_id` if it was a continue request. You can author the summary yourself, provided no async tool call is running. Or you can drop `thread` and send the entire conversation, which allows the `instructions` setting that threads reject. These options apply to beta threshold compaction (`compact_20260112`) whenever the returned `compaction` block has `content` equal to `null`.